**Giving connector reviewers something to list, search, and change**

Reviewers testing a Claude connector by hand want to list records, search data, and try write tools against resources that exist. An empty account offers none of that, so the developer populates the account with sample data ahead of time. This preparation matters for connectors that need sign-in, where the reviewer asks by email for access to a test or sandbox account during Verified review for the Claude connectors directory.